Cache hygiene for Claude prompt caching rests on a few load-bearing habits. The first is checking cache health again after each change instead of once at setup. The second is learning what a healthy cache loop looks like in the usage fields, so that a departure from it is recognizable. The third applies when cache reads drop: track down the specific invalidator, meaning the particular thing that caused the cache to stop being reused.